**I'm new to this. I assumed the Zoho Billing connector for Claude only deals with invoices, since "billing" is in the name. Have I got that right?**

No, invoices are just one of several record types it covers. According to its listing in the Claude marketplace, the Zoho Billing MCP connector can manage customers, subscriptions, invoices, payments, plans, and related billing records. So a natural-language request to an AI assistant could concern a customer or a subscription as readily as an invoice, and payments and plans fall within its stated scope too. The listing names those five kinds of record explicitly and then extends the list with the phrase "related billing records."